An engineering lead deciding whether to commit to a new AI model asks how a demanding team tested one before deepening its ties to the maker. Anthropic's Problem Solvers page gives the example of Cognition, which it calls the team behind the first AI software engineer.

When Cognition got early access to a new Claude model, whose version the page does not name, co-founder and CEO Scott Wu ran it against the company's toughest benchmark, and it held up. By then Cognition had spent months trading notes with the Anthropic team, and afterward the partnership deepened. Wu's own verdict was: "The models Anthropic built have been pretty clearly ahead of the curve. Engineers are going three, five times faster — and just shipping so much more." The speed figure is Wu's statement.